Entries headed `[Text from file <path>]` contain a connector's result that was saved to a file, something that occurs in some organizations. In a remote session transcript from the Compliance API (Claude Enterprise only), the `tool_result` block gives the file's path and a short preview, then ends with one or more of these entries. Each has the header line followed by saved text. They are not guaranteed: they can be missing, for example when the result was too long to show in the conversation.